**Who decides whether Claude's skill edits land**

People keep control over changes that Claude Tag suggests for its skills. A reviewer can approve a proposal, edit it or close it, and a person does the merging. Organizations that want a human's approval enforced ahead of the default branch can require a second approval on Claude's pull requests. Each proposal links to the thread that led to it and carries the Claude GitHub App as its identity. It arrives as an ordinary pull request against the skills repository.